**How to Put a Business Online with Instant Website by WeInc**

These steps take a site from first request to later revisions using Instant Website, WeInc's plugin for Claude.

1. **Open with a request.** WeInc lists four starter prompts: "Make me a website", "Website in seconds", "Put my business online" and "Change my website".

2. **Sign in.** The plugin needs a WeInc account. If you have none, you can create one free when Claude asks you to sign in.

3. **Describe the business.** Tell Claude what you do. Claude writes the site's text from your description, and WeInc's listing puts the time to make the site at about a second.

4. **Look over the preview.** It appears in the chat straight away and it is private. The site is not public at this stage.

5. **Say yes to publish.** Only your approval makes the site public. It then goes live on its own weinc.app address, which by WeInc's account takes under 9 seconds, and Claude reports the time it took. Making the site and putting it live at that address is free. Using your own domain instead is part of a paid WeInc plan.

6. **Ask for changes as they come up.** New hours, a new service or a different headline are all requested from Claude in conversation. Claude edits the words in the chat and publishes the change when you say so.